The vendor-agreement-review skill belongs to Anthropic's commercial-legal plugin, published in the GitHub repository anthropics/claude-for-legal. Its workflow opens with three steps. Step 1, Orient, is a first read of the agreement. Step 2, Deal-breaker check, looks for the term that the team will not sign. Step 3, Term-by-term comparison, measures the contract against the team playbook, the set of negotiating positions stored in `~/.claude/plugins/config/claude-for-legal/commercial-legal/CLAUDE.md`.